**Is there a way to see how much each skill got used in our organization, or does the API only give overall totals?**

You can get a skill-by-skill breakdown. The organization analytics part of the Claude API includes an endpoint called Get Skill Usage, which you call with a GET request:

```
GET /v1/organizations/analytics/skills
```

It reports usage separately for each skill, and it covers a given day. The results from Get Skill Usage come with cursor-based pagination, so you move through them by following a cursor rather than asking for numbered pages.